**testdino-manual-runs (TestDino skill)**

`testdino-manual-runs` is a skill in the TestDino plugin, found in the anthropics/claude-plugins-community GitHub repository. Its description says to use it when the user wants to manage a manual execution run in TestDino or update case-level results inside a run. That scope covers five activities: listing runs, creating runs for a release, inspecting a run, assigning cases, and marking case results as passed, failed, blocked, skipped, retest or untested. The skill accepts counter-style IDs like `RUN-12` for a run and `TC-156` for a test case.